A platform team's main GitHub repository receives a steady flood of pull requests, most of them dependency bumps and typo fixes. Their lead, Ravi, wants Claude's scrutiny only on the risky changes that a developer singles out.

Code Review for Claude Code has a "Manual" trigger for this. With it, reviews start only when someone comments "@claude review" on a pull request, which is useful for high-traffic repositories where the team wants to select which pull requests get reviewed. An owner chooses Manual for that repository in the Review Behavior dropdown. A developer with write access then posts a top-level comment on an open, non-draft pull request:

```
@claude review
```

Code Review runs on Team and Enterprise plans and isn't available for organizations with zero data retention enabled.